Rate limits dedicated to the 1M token context window were removed from the Claude API on March 13, 2026. The removal applied to all models that supported the 1M window. In their place, an account's standard limits applied across every context length, so a short request and a request close to 1M tokens fell under the same account limits.